**Essential telemetry in Claude Desktop on 3P: report contents**

Essential telemetry is the set of crash, error and performance reports that Claude Desktop on 3P (third-party deployments) sends to Anthropic. The reports include error messages and stack traces, the process that crashed, startup failure reasons, performance timings, and version/OS metadata. They carry a random install ID and the organization ID (see the `deploymentOrganizationUuid` key). A few settings, such as the inference provider, and a one-way digest of a session ID can also be included. The app sends no memory dumps.